# Questions and Answers on the plugin-dev agent-development Skill

**What is it, and where is it published?**
The agent-development skill, at version 0.1.0, belongs to the plugin-dev toolkit in Anthropic's GitHub repository anthropics/claude-plugins-official. It advises developers of Claude Code plugins on how agents are structured, how their system prompts are written, what conditions trigger them and which practices to follow.

**Which requests should bring the skill into use?**
Its trigger phrases include "create an agent", "write a subagent", "agent frontmatter", "agent tools" and "agent colors".

**Which model does it recommend for an agent?**
The `model` field in an agent's YAML frontmatter is required, and the recommended value is `inherit`, meaning the same model as the parent. The exception is an agent that needs specific model capabilities. The skill lists `haiku` for Claude Haiku ("fast, cheap"), `sonnet` for Claude Sonnet ("balanced") and `opus` for Claude Opus ("most capable, expensive").

**What values can `color` take?**
Six options are listed for this required field, which is the agent's visual identifier in the UI: `blue`, `cyan`, `green`, `yellow`, `magenta` and `red`. Agents that share a plugin should be given distinct colors, while agents of a similar type should be colored consistently.

**How should the system prompt be written?**
The Markdown body of the agent file is the system prompt, and the skill says to address the agent directly in the second person. Its standard template starts with "You are [role] specializing in [domain]." Five sections follow in order: Your Core Responsibilities, Analysis Process, Quality Standards, Output Format and Edge Cases.